**Porting a Files API helper from Python to Go and PHP: what are the namespaces called?**

*Our Python service calls the Claude Files API through `client.files`. What's the equivalent elsewhere?*

Every Anthropic SDK exposes the Files API twice: a stable namespace for ordinary work and a beta namespace for Files features that are still in beta. Only the spelling changes between languages:

| SDK | Stable | Beta |
| --- | --- | --- |
| Python, TypeScript, Ruby | `client.files` | `client.beta.files` |
| C#, Go | `client.Files` | `client.Beta.Files` |
| Java, Rust | `client.files()` | `client.beta().files()` |
| PHP | `$client->files` | `$client->beta->files` |

Your Go port therefore uses `client.Files` and your PHP port uses `$client->files`. If the PHP code later needs a beta Files feature, the beta namespace's classes live in `Anthropic\Beta`.